The statistical-analysis skill in Anthropic's Data Analyst plugin recommends reporting key percentiles, which it says tell a richer story than the mean alone. It lists eight of them, each with a business reading:

```
p1:   Bottom 1% (floor / minimum typical value)
p5:   Low end of normal range
p25:  First quartile
p50:  Median (typical user)
p75:  Third quartile
p90:  Top 10% / power users
p95:  High end of normal range
p99:  Top 1% / extreme users
```

In this notation the number after p is the percentile, so p50 is the median.